Paid-social work on Meta and TikTok is split across six skills in one Claude plugin. Launching campaigns falls to `adspirer-social-campaign-launch`, calling tools to `adspirer-social-ads-tools`, and analyzing results to `adspirer-social-ads-performance`. Cutting waste is handled by `adspirer-social-ads-optimization`, writing creative by `adspirer-social-ad-creative`, and overall planning by `adspirer-paid-social`. All six come with Adspirer Social Ads, made by Adspirer.